**Q: Writing an error handler for approving spend limit increase requests through the Claude API. Any special error codes?**

One. The beta Approve Spend Limit Increase Request endpoint, `POST /v1/organizations/spend_limit_increase_requests/{spend_limit_increase_request_id}/approve`, has a single endpoint-specific code: `sandbox_egress_restricted`. It comes back with HTTP status 403.

To recognize it, read `error.details.error_code` from the response body and compare that value with `sandbox_egress_restricted`. Your handler still needs a general branch, because this endpoint can also return the general HTTP errors that any Claude API method can return.